"It ended with `failed` and never revised anything," Priya told her teammate. Her setup has one agent write release summaries and a second agent check them. The task text says to reply with the summary directly in the conversation. The checking instructions, copied from an older project, say to review a file under `/mnt/session/outputs/`.

That mismatch is the kind that produces this result in Outcomes, the grade-and-revise feature of Claude Managed Agents (beta `managed-agents-2026-04-01`). The `user.define_outcome` event carries a `description` for the writer and a `rubric` for the grader, and both should agree on the location and format of the artifact being produced. When they contradict each other, the loop returns `failed` instead of thrashing through revisions.

Priya's fix is to name the same target in both texts: the description tells the writer to save `/mnt/session/outputs/summary.md`, and the rubric tells the grader to review that file.